**Decision guide: can List Plugin Shares handle this job?**

List Plugin Shares is the Claude API endpoint at `GET /v1/organizations/plugins/{plugin_id}/shares`. It reports the shares that the owner of a member-owned Plugin has given, and a `PluginShare` object stands for one such share. The cases below match common jobs to what the endpoint offers.

**You need to know who has been given a member-owned Plugin.** The endpoint fits. It lists the owner's shares to all of the organization's members, to an RBAC Group, or to an individual member.

**You want the owner's latest grant.** Read from the top of the list, since the most recently granted share comes first.

**You plan to add, edit or revoke a share.** This API does not do that job, because Plugin shares are read-only in it.

**You intend to store a share's ID and refer to that share later.** No such value exists, as a share carries no ID of its own. The request path takes `plugin_id`, which identifies the Plugin, so you list that Plugin's shares and find the one that you need among them.

**You have to name the person who granted a share.** Use the Plugin's `owner`. That member is the one who gave the share.